**Handling an agent that gave up on an error around a run's end**

When a Claude Managed Agents (beta) agent abandons a turn on an error, the client cannot tell whether the server's ending notice for a dynamic workflow run was already read. Watch what happens next. A session that returns to `running` unprompted is handling a notice, and its following idle is the one to evaluate. A session that stays idle had a failed turn; a `user.message` lets the agent continue, or the results can be taken from each `workflow_run.status_ended` event. The idle that begins this procedure, and never marks completion, carries the stop reason `retries_exhausted`.